**Worked example: matching a literature search task to the PubMed plugin**

A biology student wants to look for research articles on a medical topic while working in Claude. She opens the Claude marketplace listing for the PubMed plugin and checks it against her task in three steps.

**Step 1: compare the task with the description.** Her task is finding biomedical papers. The listing calls the plugin a "PubMed MCP server for searching biomedical literature and research articles," where MCP is short for Model Context Protocol. Both the activity, searching, and the material, biomedical literature and research articles, match what she needs.

**Step 2: read the categories.** The marketplace files the PubMed plugin under six categories: Data, Research, Health and life sciences, Medicine, Papers and articles, and Reference docs. Two of them, Health and life sciences and Medicine, name her field. Papers and articles names the kind of material she is after, and Research names the kind of work she is doing. The remaining two are Data and Reference docs.

**Step 3: see what comes with it.** The "What's included" part of the listing reads "Connectors (1)." The lone entry is a connector called PubMed, and its destination is pubmed.mcp.claude.com. She notes that address as the place the connector reaches.

**Result.** The description and categories fit her task, and she knows the plugin holds exactly one connector. She selects "Add to Claude," which opens in a new tab. A separate "Connect PubMed" link appears with the connector and also opens in a new tab.